The `bump-plugin-shas` action (anthropics/claude-plugins-community) ships with defaults for its inputs. `marketplace-path` defaults to `.claude-plugin/marketplace.json`. `allowed-hosts` defaults to `github.com gitlab.com bitbucket.org`, the same SSRF allowlist that the `validate-plugins` action uses. `npm-registry`, which can name an optional internal mirror, is empty by default. `claude-cli-version` defaults to `latest`, although the README tells users to pin it in their own workflow.